**Briefing: repository checks before Claude Security continues a scan**

The `continue-scan.md` recipe of the Claude Security plugin for Claude Code resumes a stopped scan. Before repeating the scan's `Workflow` call, it confirms that the repository is still at the scanned commit. `runDir` is the call's run directory and `scanRoot` is the scan's root folder.

**Working folder.** If the original scan ran a `cd` into `scanRoot` and the working folder now lies above that root, Claude runs the `cd` again as a Bash call of its own, ahead of the git check, and runs the `cd` back before any later stop. The exception is a `.claude/workflows` or `.claude/output-styles` entry, or a `.claude` that is a link, now standing in that root or a folder between. Claude then names it, says the command can go on there only once it is gone, and stops.

**Commit check.** When `scan-meta.json` in `runDir` holds a `revision.commit`, Claude runs this from `scanRoot`:

```bash
GIT_TERMINAL_PROMPT=0 git rev-parse HEAD
```

Run there, git reads the same settings as the script that recorded the commit. If `pwd` prints another folder, Claude adds `-C '<scanRoot>'`, and an approval request from Claude Code is expected.

**Outcomes that stop the job.** A different commit leads Claude to report both commits and say that `/claude-security continue the scan` works again once HEAD is the scanned one; if `runDir` holds `votes.json`, it adds that the findings verified so far are kept until then. A git failure is reported with what git printed, and a refused git command is reported as needing the user's permission.

**No `safe.directory`.** Claude never adds such an entry, even for one call, because git would then apply that owner's `.git/config`, which can run commands. Claude may name the option only with the words "if you trust that owner".